**One handler for all profile ID problems?**

*I catch `user_profile_required` and log "bad or missing profile". That covers every way the header can be wrong in linked billing, right?*

It covers only the missing case. In the linked billing beta, the Claude API treats an absent `anthropic-user-profile-id` header and a wrong one as different failures:

| Situation | Response |
| --- | --- |
| `bill_to: "user_profile"` is set and the header is omitted | 400 `user_profile_required` |
| The ID is malformed or isn't one of your organization's user profiles | `400 invalid_request_error`, no error code |

Your handler never sees the second row, because there is no code to match. Both are fixed by sending the customer's user profile ID. A request made with the customer's access token may omit the header without error.